**Q: Could I get a visual tool for regexes or cron expressions out of the Playground plugin, and what would be in it?**

Both appear as example topics in the data-explorer template of the Playground plugin for Claude Code, which builds self-contained HTML pages with controls, a live preview and a prompt to copy back into Claude. The regex builder example has sample strings, match groups and live highlight. For scheduling, the cron schedule builder example has a visual timeline, an interval and day toggles. A GraphQL query builder is listed as well, with type selection, a field picker and nested resolvers.